**The exception to no retention of conversation content**

Conversation content on the Claude API, meaning prompts and Claude's outputs, is not retained by default. One group of models is the exception and requires data to be retained for 30 days. The group consists of Claude Opus 5.6, three Claude Mythos versions (5, 5.1 and 5.2) and three Claude Fable versions (5, 5.1 and 5.2). An organization avoids the requirement only if it qualifies to use these models with zero data retention. Anthropic calls the models in this group Covered Models.